**The size of a token: a trade-off in language model design**

Before Claude can evaluate a passage, the characters in it are encoded as a sequence of tokens, and that sequence is what the model processes. Someone typing prose and reading prose back seldom notices the conversion. It comes into view when a developer examines precisely what goes into the model and what comes out.

How large should each token be? There are arguments in both directions. Larger tokens make better use of data, both during pretraining and at inference, so they are used when possible. Smaller tokens serve a different need: they let the model cope with words that are uncommon or that it has never met, such as a freshly coined brand name. The method chosen for tokenization therefore has consequences, and it can affect the model's performance, the size of its vocabulary, and its handling of out-of-vocabulary words.

Claude's own model line shows that the method is not fixed. On earlier Claude models, one token stands for approximately 3.5 English characters. A newer tokenizer is used by Claude Mythos Preview and by Claude 4.7 and later models, and identical text comes out about 30 percent longer in tokens under it. A passage that an earlier model encodes as 1,000 tokens would be near 1,300 on Claude 4.7.

Both figures are approximations, and the characters-per-token ratio shifts with the language as well as the model. A developer on the Claude API who needs the exact count for a given text gets it from token counting, applied with the particular model that will receive the text.